Code that processes stored events from Claude Managed Agents (beta) needs no branch for preview events, whether it reads the session's history at `GET /v1/sessions/{session_id}/events` or the history of a session thread. Previews exist on the open stream while the model generates text, and nothing writes them to either history. The two event types that are left unpersisted in this way are `event_start` and `event_delta`.